**For a spokesperson video, I figured the QuickDesign skill would have Claude generate speech, clone the voice and overlay lipsync. Isn't that its usual route?**

No. Those chains are retired in the QuickDesign skill. Its UGC video pipeline tells Claude not to propose any TTS (text-to-speech) + voice-clone + lipsync chain and to use `audio_urls` instead. That term refers to the audio reference that Seedance 2.0 reference-to-video accepts. In practice, Segment 1 is generated with native audio, its audio is extracted, and the file goes to every later segment through the `--reference-audio` flag of `quickdesign video generate`. Each of those later calls is one Seedance API hit, and the voice match happens natively inside Seedance 2.0.